**Two failure flags per turn when you skip the tool runner**

A single "something failed" flag is wrong for a custom loop serving both a browser and a desktop. With the beta browser and computer toolsets in the Claude Python and TypeScript SDKs, failed calls are tracked separately for each toolset in every turn. The two toolsets have different text for a skipped call, so reply with the one for the toolset the call targets. To answer a call, find the instance whose `toolset_name` (`toolsetName` in TypeScript) equals the call's `toolset_name` and use its `tool_result` (`toolResult` in TypeScript).